A secret that you rotated or deleted after a backup comes back when you restore that backup of self-hosted Claude Managed Agents, and the server is able to use it from the moment it starts. Suppose that you swapped a stored token for a new one between backup and restore: the database now contains the old token again. The remedy is to go to the issuing service and revoke that outdated vault credential there.